Whether a bar practice question gets written, flagged or withheld depends on how sure Claude is of the underlying rule. Withholding applies when there is no reliable rule: the student is told to skip the area or use their prep course, and nothing is fabricated. A flag, `[UNCERTAIN: specific reason]`, applies to jurisdiction-dependent rules, minority rules and rules Claude may have slightly wrong, together with advice to check prep course materials first. Black-letter rules get an ordinary question. These levels, named Don't know, Uncertain and Confident, are set by the bar-prep-questions skill in claude-for-legal's law-student plugin from Anthropic.